The pool-chemistry advisor that a swim school's developer configured in the browser is finished, and she messages a colleague: "What do you need from me to call it from our scheduling backend?" The answer is two identifiers. An agent built in the Claude Console belongs to Claude Managed Agents, in beta on the Claude API and Claude Platform on AWS. Code runs it by creating a session, a stateful resource, and that call references both the agent ID and the environment ID. She copies each from Console. In the Python SDK, with example values:

```python
session = client.beta.sessions.create(
    agent="agent_01J8XkN5uT3vHpLqRfWdY2",
    environment_id="env_01K2mPsT7hNwR4jXuLvCqD8",
    title="My first session",
)
```

Her colleague puts the school's agent ID in `agent` and its environment ID in `environment_id`. The required beta header is `managed-agents-2026-04-01`.